**Q: Can I use an MCP tunnel with Claude Managed Agents on Claude Platform on AWS if I pick a different environment type?**

Changing the environment won't help. MCP tunnels, which let Anthropic reach a private MCP server such as one in front of an internal wiki, are available only on the Claude API. Neither Claude Platform on AWS nor Claude Models on Google Cloud (Anthropic managed) offers them, and that is true for a cloud environment (Anthropic runs the sandbox) and a self-hosted sandbox (you run it) alike.

On the Claude API, a tunnel works with either environment option in Claude Managed Agents (beta). MCP tunnels are in research preview, so you need to submit an access request to use one.